When a page goes off at night, on-call engineer Nadia jumps between a status view, a metrics graph, the alert history and a folder of recovery instructions. She wants to prototype an agent that pulls these together during an outage.

In the Agent SDK workshop (anthropics/agent-sdk-workshop), the `ops` tool category covers this ground. It is one of the pre-built tool groups available to every breakout, and it is useful for SRE (site reliability engineering) and incident response agents. Its five tools are `get_service_status`, `query_metrics`, `get_recent_alerts`, `search_runbooks` and `read_runbook`. Nadia enables them in the Python `config.py`:

```python
TOOL_CATEGORIES = ["ops"]
```

The category reads from `services.json`, `alerts.json` and `runbooks.json`, so her prototype investigates the services, alerts and runbooks recorded in those three files.